# Rollout walkthrough: a remote MCP server through the Enterprise Admin Console

Priya administers Claude Desktop on 3P and is deploying a remote MCP server to her users as a managed connector. An entry can be created in three places: the Enterprise Admin Console, the in-app configuration window (**Connectors**, then **Add server**), or the `managedMcpServers` key delivered by MDM or a bootstrap server. Her organization uses the console.

She opens **Organization settings**, goes to the **Connectors** page under **Desktop 3P**, clicks **Add > Blank** under **Managed MCP servers**, and saves the entry. Then she restarts Claude Desktop.

The server needs a sign-in and has never connected. A remote server in that state can be on the **Plugins** page under **From your organization**, and the next place to look is **Plugins > Your plugins > Show all**. Priya finds it and signs in.

Her app is 20.10192.0 or later, the minimum for copying tools into the console. On the server's page under **Plugins** she clicks **Copy tools**. In the console she reopens the entry on the same **Connectors** page, pastes into the box under **Tool permissions**, picks a rule for each tool or group of tools, and clicks **Save changes**. The console knows only the tools that existed when she copied them, so she notes that the copy has to be repeated after the server's tools change.

Finally she checks in Claude Desktop that the server connects, a step that follows every save or deployment. An administrator who works in the in-app configuration window can also click **Test this connection**, which displays the server's tools or the error it returns.